**Which switch stays off when an Owner registers a tunneled server?**

An MCP server on a Claude Enterprise MCP tunnel whose OAuth authorization server is outside your network and doesn't block Anthropic by source IP follows the ordinary path in claude.ai. From **Organization settings > Connectors**, the Owner or Primary Owner clicks **Add connector** (or **Add**), picks the custom connector option, answers **Web** if asked for a type, and fills in the URL, name, and authentication settings. An internal or Anthropic-blocking authorization server may need a different procedure. On the ordinary path, the setting left off before the final **Add** is **Tunnel OAuth configuration**.